General patterns and trends are kept, and private or sensitive details are left out: this is how information is treated when Anthropic does research or studies aggregate product usage with its analysis system. The anonymization and aggregation happen automatically. The system that performs them is Clio. Anthropic's safety work relies on another version of Clio, where results can be traced to particular accounts and access is tightly restricted.